**Startup settings in the Claude Code VS Code extension**

The startup settings of the Claude Code extension for VS Code control how the extension starts Claude Code. Four settings belong to this group: `claudeCode.environmentVariables`, `claudeCode.usePythonEnvironment`, `claudeCode.disableLoginPrompt` and `claudeCode.claudeProcessWrapper`. They cover environment variables for chat panel sessions, activation of the workspace's Python environment, skipping authentication prompts, and the executable that launches the Claude process. To change one, search VS Code's settings for its full name, including the `claudeCode.` prefix.